**Reading platform feature ratings for the right product**

A platform feature rated eligible for zero data retention or HIPAA readiness in the Claude platform features table holds that rating in the Messages API. A team building on Claude Managed Agents faces a different rule, since nothing there qualifies for HIPAA readiness and almost nothing qualifies for legacy zero data retention (Legacy ZDR). The single case that is eligible under Legacy ZDR is self-hosted Managed Agents.